**Create Bundle Domain: default methods, overrides, and retries**

Create Bundle Domain, in Anthropic's beta Organization API, allows or blocks requests in sessions that can use a Claude Tag Bundle.

```
POST /v1/organizations/claude_tag/bundles/{bundle_id}/domains
```

Allowing a named host covers only `GET`, `HEAD`, and `OPTIONS` by default, and it stops other methods that only the environment allowed. A block can be overridden by a Bundle attached closer to the Slack channel. After a timeout or a 5xx error the request can be sent again, and it returns 409 if the Bundle Domain was already stored.